Tidying up a cloned repository, a technical writer notices that a setup guide has an unusual filename and thinks about renaming it to the conventional one.

In the OpenShell quickstart for Claude Managed Agents, in anthropics/claude-quickstarts, the walkthrough file is named `setup-skill.md`. A file named `skill.md` or `SKILL.md` must never be added to that directory. The reason is how the `ant` CLI works: `ant apply` walks the directory it is given, and with either filename present, `ant apply .` would take the whole directory for one skill resource. It would then stop finding the agent in `./agents/openshell-demo.md` and the environment in `./environments/self-hosted.yaml`.

The writer should leave `setup-skill.md` under its current name and avoid both spellings for any new file in `managed-agents/self-hosted-sandboxes/openshell`.